**`classifierContext` in TypeScript Agent SDK `PostToolUse` hooks**

`classifierContext` is a field that a `PostToolUse` callback can return in `hookSpecificOutput` in the TypeScript Claude Agent SDK, v0.3.236 or later. It holds a short note about the tool call's result, addressed to the auto mode permission classifier. The note has a length cap and follows a synchronous-only rule. Since the callback runs in your application's own process, the classifier may weigh a user statement relayed in the note as user intent, so take care with what you put in it.